`between_tools` is the thinking type that turns thinking off on Claude Sonnet 5.5 in the Claude API. It must be sent with effort at `high` or below:

```
thinking: {type: "between_tools"}
```

It takes over the job of `thinking: {type: "disabled"}`, which Claude Sonnet 5.5 rejects with a 400 error. This is one of the model's breaking changes from Claude Sonnet 5.